**My hand-rolled SigV4 signer needs a service name for Claude Platform on AWS, and my IAM policy needs an action prefix. Are those two different strings?**

One string does both jobs: `aws-external-anthropic`. Your signer uses it as the SigV4 service name, and IAM uses it as the namespace in front of every Claude Platform on AWS action. Action names therefore follow the pattern `aws-external-anthropic:<Action>`, as in this policy fragment:

```json
"Action": ["aws-external-anthropic:CreateInference"]
```

Actions such as `aws-external-anthropic:CountTokens` and `aws-external-anthropic:ListModels` are built the same way. The caller also needs two permissions from the AWS STS namespace, `sts:GetWebIdentityToken` and `sts:TagGetWebIdentityToken`, which keep their `sts:` prefix.